**Code review: a Python helper that builds Claude Tag update bodies**

This helper prepares the `settings` object for Update Slack Channel and Update Slack Workspace in the Claude Tag API (beta, Claude Enterprise organizations only).

```python
def update_body(stored, mode):
    return {"settings": {
        "environment_id": stored["environment_id"],
        "reply_mode": mode,  # "mention_only", or None to reset
    }}
```

**The mode has the wrong shape.** `reply_mode` controls how Claude takes part in a channel, and it must be an object with a known `type`. A bare string returns `400`, as does an object whose `type` is missing or unknown.

**`None` is not a reset.** A stored reply mode can't be cleared, so `null` sent to a channel that stores one returns `400`. Store `{"type": "automatic"}` to get Claude's default behavior back. On a channel that stores no mode, or on a workspace, `null` changes nothing.

**Workspaces need their own branch.** Only channels store a reply mode, and a workspace's JSON always shows `null` for it. Any non-`null` value sent to a workspace returns `400`, and so does one sent to a channel that can't store a mode.

**The environment line can stay.** Suppose the level is on a restricted pool, meaning a self-hosted runner pool that only some members may use. A read returns its `ccpool_` ID like any other, and resending that ID to the level that stores it leaves the environment unchanged. Make sure that `stored` holds the stored values of the level being updated.

```python
def update_body(stored, mode, is_workspace):
    settings = {"environment_id": stored["environment_id"]}
    if not is_workspace:
        settings["reply_mode"] = {"type": mode or "automatic"}
    return {"settings": settings}
```

The caller still has to handle `400` for channels that can't store a mode.